**Questions Administrators Ask About Claude Desktop on AWS, Google Cloud, and Microsoft Foundry**

The answers below reflect Anthropic's announcement of June 22, 2026.

*Can the setup be checked before employees see it?*
Yes. Ahead of rollout, an administrator can verify the connection, test every connector, and confirm which Claude models the organization's provider serves.

*What happens if a setting is wrong?*
Claude Desktop has a model guard, which keeps routing on Claude even if a setting is misconfigured. Anthropic states that the guard covers GovCloud too.

*How does Claude reach company mail and documents?*
A Microsoft 365 connector provides that access through the organization's own Entra app. It comes with tenant allowlisting. Its support for GCC High/DoD endpoints is in beta.

*What if residency requirements are very strict?*
Anthropic advises using its local connector in that case, so that the connection stays between the device and Microsoft.

*Has any customer described deploying through its existing cloud?*
Hanwha Solutions has. Sarang Oh, the company's Analytics/AI Team Leader, said that it rolled out Claude Desktop fast through its existing cloud environment and needed no separate vendor contract. Oh credited the company's own LLM Gateway with letting one team deploy the app to hundreds of users worldwide, "with no heavy infrastructure build-out."